**Nextflow Pipelines skill**

Nextflow Pipelines is a skill in Anthropic's Bio-Research plugin that runs nf-core bioinformatics pipelines on sequencing data, either local data or public GEO/SRA data. It covers three pipelines. The rnaseq pipeline handles gene expression and differential expression, sarek performs germline and somatic variant calling (WGS/WES), and atacseq carries out chromatin accessibility analysis.